When someone wants to add a requirement to a project, a team can insist on a price: something else leaves the scope, or the timeline gets longer. Requiring one of those two in exchange for every addition is a way to hold back scope creep. The recommendation comes from write-spec, the skill in Anthropic's product-management plugin that writes feature specs and product requirements documents.